**Q: What if a row-limited QuickBooks aging call is all a skill has? Can it just quote the summary total?**

Not as the total. The QuickBooks report traps file in Anthropic's Small Business plugin tells skills never to quote `summary.totalReceivables` or `summary.totalPayables` from a constrained call, meaning one limited with something like `top_n`. Those fields are computed over only the rows returned, and the response doesn't flag them as partial.

When the constrained call is the only one available, the file requires two things: label the figure "top N only" in the output, and say so out loud. The normal route to a true total is a separate call for the balance-sheet accounts receivable or accounts payable line.